**Briefing: Bun's Rust port, as reported by Anthropic on July 16, 2026**

**Background.** Jarred Sumner, co-founder of Bun and Member of Technical Staff at Anthropic, used Claude Code to migrate Bun from Zig to Rust. Anthropic reported that a million lines of code were produced in less than two weeks and that 100% of Bun's existing test suite passed in CI before merge. Nineteen regressions surfaced after merge, and all had been fixed.

**Status.** At the time of Anthropic's article, the migration was in production.

**Tradeoff.** Anthropic noted that every migration has tradeoffs and gave one for Bun. About 4% of the Rust code sat inside "unsafe" blocks. These were mostly single-line pointer operations at C/C++ boundaries.

**Memory.** Every memory leak that the team's tooling can detect had been fixed, a claim limited to what that tooling finds. One benchmark of 2,000 repeated builds fell from 6,745 MB of memory to 609 MB.

**Binary size.** The binary was 19% smaller. Anthropic gave this figure for Linux and Windows.

**Speed.** Cross-language optimization made the port 2–5% faster across HTTP serving and real-world workloads like `next build` and `tsc`.

**Assessment.** Anthropic called the new codebase "measurably better" and presented these figures under the heading "Review loop results, not code."